`devbox-container` in this `~/.ssh/config` entry is a host name that takes a Claude Desktop SSH session into a Docker container:

```text
Host devbox-container
  User dev
  ProxyCommand ssh build.example.com docker exec -i devbox /usr/sbin/sshd -i
```

The entry starts an SSH server in the container for each connection. Substitute your own values for the container `devbox`, its user `dev` and the machine `build.example.com`. Run `ssh devbox-container` in a terminal until it opens a shell in the container without a prompt, then type `devbox-container` in Desktop's **SSH host** field.